**Q: Our designer says Claude Code can turn her Figma mockups into something that actually runs. Is she right?**

She is. The Figma Connector allows Claude to access designs within Figma, and that access lets Claude Code create working prototypes of websites, applications or user interfaces based on designs created in Figma. Connector is the name used in Claude for an MCP Server that you can connect to instantly. MCP, the Model Context Protocol, is the open standard that defines how large language models communicate with external systems. Anthropic presented Figma in Claude Code as an example of MCP in action in its October 31, 2025 article explaining the protocol.